**Q: I'm writing a parser. What does a successful response look like when I fetch a Connector Request Block from Claude's Connectors API?**

The example 200 response for `GET /v1/organizations/connector_request_blocks/{directory_connector_id}` looks like this, with placeholder values:

```json
{
  "created_at": "2019-12-27T18:11:19.117Z",
  "directory_connector": {
    "id": "id",
    "description": "description",
    "directory_url": "directory_url",
    "name": "name",
    "type": "directory_connector",
    "url": "url"
  },
  "type": "connector_request_block"
}
```

At the top level are the `created_at` timestamp, `type` set to `"connector_request_block"`, and a `directory_connector` object describing the connector that members are stopped from asking for. The block has no ID of its own, so key on `directory_connector.id`. The Connectors API is in beta, requires `anthropic-beta: ce-connectors-2026-09-16`, and is for Claude Enterprise organizations only, not Claude Platform (Claude Console) organizations or those with HIPAA readiness enabled.